One narrow doubt nags the developer of a wedding-speech drafting app: does asking Claude for shorter drafts get the finished text to users sooner? The owner has approved some Claude API spend to find out, and the developer's first instinct is to replay every saved request through every variant he can think of. The run to recommend is the cheapest one that can answer the question. Here that is the current setup timed beside the single change, on the same tasks, from the same client. Before starting, he states the plan in one line: what will run, how many requests, roughly how long it will take, and which credential variable and base URL it will use. If the difference lands inside the noise, "can't tell" is the result he reports.